**Q: Our Office installs are in several languages. Does the Claude add-in for Word report which one a user has?**

In one place. Claude for M365 in Word sends Anthropic a metric that counts Claude's edits. When the edit is to a list, that metric says which language Office's menus are in. For the languages the add-in lists, the value is a two-letter code with no region. For anything else it is only `other` or `unknown`.

No other metric carries Office's language, and it is absent from usage events and from the traces and logs sent to Anthropic. One indirect signal exists: a separate metric value records which known sentence a Word error message matches, and a match can show that Word's messages are in English.